**Comparison: Two Starting Questions for AI, as NDWA Frames Them**

The National Domestic Workers Alliance (NDWA) coined the phrase "dignity-driven AI" for the approach behind Ask Aya, its support tool built on Claude. Alistair Stephenson, NDWA's Chief Strategy and Impact Officer, explained the term to Anthropic through a series of contrasts.

| Topic | What NDWA set aside | What NDWA chose |
|---|---|---|
| First question | "What can this technology automate?" | "Whose life and work can this improve, and who gets to decide?" |
| View of AI before building | Presupposing AI as "some kind of silver bullet" | Research, worker organizing, and governance |
| Domestic and care work in talk of AI disruption | Not usually the first jobs people think about | Jobs that people should think about |

The second row has a concrete history. NDWA took a cohort of its home care council members to San Francisco, where they asked technology leaders about AI's opportunities and harms for domestic work.

Stephenson supported the third row by calling care one of the economy's fastest-growing and most essential sectors. In his view, it depends on human relationships, trust, judgment, and dignity that AI cannot replace.

From these positions he drew a definition: dignity-driven AI uses technology to strengthen workers, support human connection, expand worker voice, and improve the quality of work.

Both halves of the chosen question have an answer in Ask Aya. The person whose work it is meant to improve is a nanny, cleaner, or home care worker who faces a hard workplace moment and needs to self-advocate while alone, unsure, or afraid to ask someone else. Workers also share in the deciding. Stephenson said that they help set the red lines, test the responses, shape the tone, and judge whether the tool is useful in real moments on the job.